**Cheat sheet wanted: Python methods for Claude Managed Agents sessions that already exist.**

Four methods on `client.beta.sessions` (the SDK's beta namespace) cover the common work. Three of them act on one session and take its `session_id`: `retrieve` gets the details, `archive` archives the session, and `delete` deletes it. The fourth, `list()`, lists sessions and can be called with no arguments.

```python
sessions = client.beta.sessions.list()

session = client.beta.sessions.retrieve(session_id="sesn_011CZxAbc123Def456")
client.beta.sessions.archive(session_id="sesn_011CZxAbc123Def456")
client.beta.sessions.delete(session_id="sesn_011CZxAbc123Def456")
```

Archiving and deleting are separate methods, so call the one you mean. The value for `session_id` looks like `"sesn_011CZxAbc123Def456"`, and a session created with `client.beta.sessions.create` exposes its own as `session.id`.